**Design note: retries in automation that resolves spend limit increase requests**

This note covers a job that works through members' requests for higher spend limits (caps on usage credit spending) using the Claude Enterprise Admin API. The API is in public beta and serves organizations on Enterprise plans with usage credits enabled. Its `approve` and `deny` endpoints behave differently when a request has already been resolved, so the job needs separate retry handling for each.

*Deny.* Repeating a denial on an already-denied request returns 200 with the existing resource, so the job can treat the retry as a success. Denying a request that was approved returns 400 with "spend limit increase request is already approved". The contrast lets automation tell its own retry apart from a conflicting decision.

*Approve.* A second approve call does not succeed again. Whether the request was earlier approved or earlier denied, the response is 400 with "spend limit increase request is already resolved". Because that message covers both outcomes, the job should read the request's status with `GET /v1/organizations/spend_limit_increase_requests/{spend_limit_increase_request_id}`, which requires the `read:spend_limits` scope.

*Missing requests.* Both endpoints return 404 when the request is not found in the organization, and also when the requester has ceased to be a member.

*Recording outcomes.* An example approved response shows fields worth logging. `resolved_at` is a timestamp, `resolved_by` has the type `scoped_api_key_actor` with a `scoped_api_key_id` such as `apikey_01ZyXwVuTsRqPoNmLkJiHg`, and `actor` is the requesting member as a `user_actor` with `user_id`, `name` and `email_address`. In that example `spend_summary` is null, so the logging code has to accept a null there.